Late on a Friday, freelance consultant Owen needs the files from one version of a skill he built for a client. He has a terminal, an Anthropic API key and no wish to write a program for a one-time job.

A single curl command against the Claude API does it. The Download Skill Version Content endpoint (beta) returns the version's content as a zip archive. Owen sets `SKILL_ID`, `VERSION` and `ANTHROPIC_API_KEY` in his shell and runs:

```bash
curl https://api.anthropic.com/v1/skills/$SKILL_ID/versions/$VERSION/content \
    -H 'anthropic-version: 2026-10-21' \
    -H "Authorization: Bearer $ANTHROPIC_API_KEY"
```

The key travels as a Bearer token in the `Authorization` header, and `anthropic-version` is set to `2026-10-21`. `VERSION` holds the version ID here, because the request does not carry the `skills-2025-10-02` beta header. Owen redirects the output to a file to keep the archive.